To tighten up a bookkeeping agent, a developer writes a loop that stamps `"strict": True` onto every entry in the `tools` list. The agent types invoices into an old desktop program, downloads statements from a supplier's website, and calls a custom `log_invoice` function. After the change, the Claude API rejects its requests.

The loop is too broad. Strict tool use, which makes tool inputs follow a JSON Schema, isn't accepted on two toolset entries:

* computer use: `computer_toolset_20260801`
* browser use: `browser_toolset_20260801`

A request that sets `strict: true` on either entry is rejected. The fix is to leave the property off both toolset entries and set it on tools like `log_invoice`, as a top-level property alongside `name`, `description` and `input_schema`. For that tool, the `input` strictly follows the schema when the stop reason is `tool_use`.